**Troubleshooting: `ValueError` when creating a Bedrock client after upgrading to `anthropic` 1.x (Python)**

*Symptom.* Code that ran on the 0.x Python SDK now fails on the line that builds the Amazon Bedrock client:

```python
client = AnthropicBedrock()
```

The exception is `ValueError`, raised at construction. `AsyncAnthropicBedrock()` fails the same way.

*Cause.* No AWS region is configured. In 0.x the client issued a warning in this situation and fell back to `us-east-1`. Version 1.x has no such fallback.

*Where the client looks.* Check these sources in the order the SDK consults them:

1. The `aws_region=` constructor argument.
2. The `AWS_REGION` or `AWS_DEFAULT_REGION` environment variables.
3. The region configured for the boto3 session or for `aws_profile`.

The third step includes a 1.x change: the profile named in `aws_profile` is now honoured for region lookup. A client built with a profile that has a region configured meets the requirement with no further setting.

*Fix.* Find out first whether the real deployment already supplies a region. Look at env files, Dockerfiles, deployment manifests and AWS profile config. If a region is demonstrably provided there, the call site can stay as written, and the failing environment is simply missing that configuration. Otherwise, pass `aws_region=` or set `AWS_REGION`.

Avoid writing `aws_region="us-east-1"` merely to silence the error. That value is correct only when someone confirms that the old implicit default was the region actually in use. When nobody can tell yet, record the call site as needing a region and do not guess one.